Code review with the Claude Agent SDK takes two forms in the anthropics/claude-cookbooks standalone recipes. When each pull request should be examined by a team of agents that also writes fixes, the recipe is "Unblocking code review with the Claude Agent SDK". When an entire repository should be reviewed on a schedule by a single read-only agent, the counterpart recipe is "Build a Scheduled Repository Reviewer".